No long-lived keys exist in the build pipeline of a subtitle-translation service: it authenticates to the Claude API with Workload Identity Federation, which issues short-lived tokens. The developer assumes that the company's new network restriction affects only callers with keys.

It affects both. In a Claude Platform organization, IP allowlisting (beta) applies whether a request carries an API key or a Workload Identity Federation token. The covered Claude API endpoints include:

- Messages
- Message Batches
- Token counting
- Models
- Files
- Skills

So the pipeline's steps that list models, upload subtitle files, or submit batches must all run from listed public addresses, and the CI network belongs on the list. The allowlist also restricts access to the Claude Console UI, which means that the developer's own network has to be listed before he can use the Console.